# How to request your organization's Claude API costs with the legacy Get Cost Report endpoint

Get Cost Report, `GET /v1/organizations/cost_report`, returns an organization's Claude API costs in USD, aggregated into daily buckets. It belongs to the legacy Usage and Cost API. A new integration should call `GET /v1/organizations/analytics/cost` in the Usage and Cost Analytics API, so these steps are for people who maintain existing code.

**1. Make the key available.** The command below reads it from the shell variable `ANTHROPIC_API_KEY` and sends it as a bearer token in the header `Authorization: Bearer $ANTHROPIC_API_KEY`.

**2. Choose a start time.** `starting_at` takes an RFC 3339 timestamp, and buckets that start on or after it are returned. Every other query parameter (`bucket_width`, `ending_at`, `group_by[]`, `limit`, `page`) is optional, so the smallest request sends `starting_at` alone.

**3. Send the request.**

```bash
curl -G https://api.anthropic.com/v1/organizations/cost_report \
    -H 'anthropic-version: 2026-10-21' \
    -H "Authorization: Bearer $ANTHROPIC_API_KEY" \
    -d 'starting_at=2024-10-30T23:58:27.427722Z'
```

The `-G` flag is what makes curl pass the `-d 'starting_at=...'` value as a query parameter on this GET request. The other header, `anthropic-version: 2026-10-21`, names the API version.

**4. Read the top level of the reply.** A success comes back as HTTP 200 with a JSON object that has three fields:

- `data` is an array of time buckets, oldest first.
- `has_more` is a boolean that says whether further results exist.
- `next_page` is a pagination cursor, which is `null` when `has_more` is false.

One page holds at most `limit` buckets. The default is 7, the minimum is 1 and the maximum is 31.